**Moving a Claude Managed Agents job to batch for half price**

*We run an overnight agent as a Claude Managed Agents session. Since nobody is waiting on it, I plan to get the Batch API rate on top. Any catch?*

That combination isn't available. The Batch API, which gives 50% off tokens in return for results within 24 hours, does not combine with Claude Managed Agents sessions. Two other features are excluded as well: fast mode and message threads. Outside those three, batching works alongside most of the cost-optimization levers on the Claude Platform; prompt caching is one example, since the batch discount also covers cached tokens. When estimating savings, count the batch rate only for requests that use none of the three excluded features.